**I assumed the `signature` on a Sonnet 5.5 thinking block only covers the thinking text. Wrong?**

It records more than that. On a Claude model with preserved thinking, such as Sonnet 5.5, the `signature` of a `thinking` block records the model that produced the block and the conversation that produced it. The conversation here has three parts:

- the top-level `system` prompt
- the set of `tools`
- every message before the block

So a block written at turn 12 is tied to the system prompt, the tools and all the messages that came ahead of it. Changing any of them in a later Claude API request means the block no longer matches what its `signature` recorded.